**A smaller model is not automatically the faster choice**

Switching to a smaller Claude model at higher effort may lose on speed and on quality to a bigger model set to lower effort, or it may win on both. Since either outcome is possible, a Claude API latency experiment varies the model, the effort level and the thinking setting jointly and scores the combinations on the project's eval. This joint sweep is the model x effort x thinking stage of a measured latency search.